**Why a plugin command in Claude Code needs an absolute path or `PATH`**

The user's home directory is where Claude Code starts the shell command that locates a tool-generated plugin. Windows machines execute it with `cmd.exe`, while other platforms use `sh`. Because of that starting location, a marketplace maintainer should refer to the program by absolute path or pick one available on `PATH`. The rule applies to the `command` field of a `command` plugin source in `marketplace.json`.